**I'd like to look up each dropped thinking block in my own `messages` list automatically. Is the location Claude reports safe to index with?**

It is if you take it from `input_transformations`, the array that a Claude API response includes when you send the `thinking-binding-controls-2026-08-01` beta header to a model that supports thinking. An entry has three fields:

```json
{
  "type": "thinking_dropped",
  "path": "messages.1.content.0",
  "reason": "prefix_binding_mismatch"
}
```

`path` is always the block's place as you sent it, with every message counted separately. The position in the "bound to a different conversation" 400 error carries no such promise. That error counts a `role: "system"` message, or a second message of the same role in a row, as part of the message before it, so its number can be lower than the index in your array.